**I administer our Contentful space but I'm not a developer. Will I have to edit code to change what Claude's Contentful MCP plugin is allowed to do?**

You won't. The Contentful Remote MCP App, which makes Contentful spaces accessible to AI agents, includes a feature called the Admin Dashboard. The Contentful MCP listing in the Claude marketplace describes it as a simple, purpose-built UI for space administrators. In it you review the tool permissions and update them without touching code. Those permissions determine which Contentful tools are available to AI clients, and the dashboard becomes available once the app is installed.